**Handling a busy intake channel in Slack**

Requests pile up in Slack channels run by IT, ops and support teams, and some of them repeat. Claude can work through that intake by replying where it has an answer, marking duplicates, routing what is left and reporting the themes across requests. An admin does not need to link any tool first, though a team that wants items filed can optionally connect an issue tracker. This is the "Triage requests" use case of Claude Tag, which is Claude in Slack.